**Our sales team wants PowerPoint files generated from a button in an internal Python app. What does the call to Claude Opus 5.6 look like?**

One Messages API request covers the generation. It selects Anthropic's pre-built `pptx` Agent Skill in `container` and supplies the code execution tool, which is how the skill runs:

```python
response = client.messages.create(
    model="claude-opus-5-6", max_tokens=16000,
    container={"skills": [{"type": "anthropic", "skill_id": "pptx", "version": "latest"}]},
    tools=[{"type": "code_execution_20260521", "name": "code_execution"}],
    messages=[{"role": "user", "content": "Create a 3-slide presentation on X"}],
)
```

Replace the user message with your topic. No beta header is involved. The `.pptx` file is written inside the container, and the response carries a file ID for it; pass that ID to `client.files.download(file_id)` to retrieve the deck for your users.